**Comparison: Apple's on-device models and Claude within the Foundation Models framework**

An app built on Apple's Foundation Models framework, which gives Swift developers native access to models, can draw on two kinds of model since Anthropic announced its Swift package for Claude on June 8, 2026. Anthropic's announcement assigned them different kinds of work.

| | Apple's on-device models | Claude |
|---|---|---|
| How the app reaches it | Through the Foundation Models framework | Through the same framework, using Anthropic's Swift package |
| Kind of request | Fast, local tasks | Requests that call for multi-step reasoning, code generation and more |
| Named examples | Summarization, extraction | Searching the web for current information, executing code for data analysis |

A job such as summarizing a passage or extracting details from it fits the on-device column, because it is quick and local. A request that needs several steps of reasoning, or one that asks for code to be written, is the point at which a developer can hand off to Claude. Anthropic added that Claude can also search the web when current information is needed and can execute code to analyze data.

The handoff does not have to move the user anywhere, since Claude's response can be streamed back into the same view. Anthropic summarized the pairing in one sentence: "It's one experience for the user, backed by the right model for each step."